A licensing associate has a draft forecast in which one stage carries three separate "Data:" bullets, and she wants to know how the edited version should look. The copy-editing prompt of Anthropic's Clinical Trial Forecast skill fixes the format. Grounding bullets in a stage-by-stage narrative use exactly four labels, each once per stage and in this order: **Anchored on**, **Model choice**, **Why not**, **Swing**.

Claude is told to merge several bullets with the same label into one, moving the per-source detail into the stage's table if there is one. Older labels are renamed:

- *Data* becomes Anchored on.
- *Modeling choice* becomes Model choice.
- *Alternatives considered* becomes Why not.
- *What it does to the forecast* becomes Swing.

Her three "Data:" bullets should thus end up as a single **Anchored on** bullet.